**The `client.Beta.Sessions.Threads` service in the Anthropic Go SDK**

`client.Beta.Sessions.Threads` is the beta service for the threads of a session, and it has three methods. `Get` fetches one thread with GET /v1/sessions/{session_id}/threads/{thread_id}. `List` reads GET /v1/sessions/{session_id}/threads. `Archive` sends POST /v1/sessions/{session_id}/threads/{thread_id}/archive. Both `Get` and `Archive` return `*anthropic.BetaManagedAgentsSessionThread`, and `List` returns a `*pagination.PageCursor` of that type. The service has no `New`, `Update` or `Delete`.

```go
// getParams:     anthropic.BetaSessionThreadGetParams
// listParams:    anthropic.BetaSessionThreadListParams
// archiveParams: anthropic.BetaSessionThreadArchiveParams
thread, err := client.Beta.Sessions.Threads.Get(ctx, threadID, getParams)
page, err := client.Beta.Sessions.Threads.List(ctx, sessionID, listParams)
archived, err := client.Beta.Sessions.Threads.Archive(ctx, threadID, archiveParams)
```